**Q: How do I make the balance sheet check row turn red when it's off, the way the 3-statement-model skill in anthropics/financial-services specifies?**

The skill's formatting reference offers two ways. One is to apply this custom number format:

```
[Red][<>0]0.00;[Red][<>0](0.00);0.00
```

The other is to use Excel conditional formatting with the rule "Cell Value ≠ 0" → red font.

The Balance Sheet check row sits below Total Liabilities and Equity. A non-zero value is an error and displays in red. When the balance sheet balances correctly, the check equals 0 and the value displays in black or standard formatting. The skill is part of the model-builder agent plugin in Anthropic's GitHub repository.